A protocol for a device trial should use device terms, a protocol for a drug trial should use drug terms, and the part on dose modifications should suit whichever type of intervention is under study. Claude is told to confirm these points before it finalizes Sections 6-7 of a draft protocol. The instruction comes from the quality checks of Step 3, Clinical Protocol Intervention Details, in the clinical-trial-protocol skill of Anthropic's anthropics/healthcare GitHub repository.